**Working out who inserted the refused message**

An analyst at a logistics firm uses Claude Code through the company's LLM gateway, a service that sits between Claude Code and the Claude API. One morning this appears on her screen:

```text
API Error: 400 messages.6: role 'system' must precede an 'assistant' message or end the array; ...
```

The API refused a system message because of its position in the conversation. Claude Code can recover when the message is its own reminder or attachment text, by retrying once with the text as user messages. When the error is displayed, the refused message is one that Claude Code can't remove, which usually means a proxy or gateway added a system message of its own.

She should check her version before blaming the gateway. Before v2.1.280, Claude Code didn't recognize this wording, so the error also appeared for system messages Claude Code itself sent, and every later turn failed the same way.